The pdf skill in Anthropic's anthropics/skills repository uses two different vertical coordinate conventions. In Approach A for non-fillable forms, which works from form_structure.json, y=0 is at the top of the page and y increases downward. For fillable forms, the `rect` bounding boxes written by `extract_form_field_info.py` have y=0 at the bottom of the page. FORMS.md calls both of them PDF coordinates.